`r.text` and `r.content` were attributes on the object that `.with_raw_response` returned in the `anthropic` Python SDK 0.x. Version 1.x replaces both with methods: `.text` becomes `.text()`, and `.content` becomes `.read()`. The change is breaking and applies to the sync client as well as the async ones, where the calls are also awaited.

| 0.x | 1.x sync | 1.x async |
|---|---|---|
| `r.text` | `r.text()` | `await r.text()` |
| `r.content` | `r.read()` | `await r.read()` |